A recipe-scaling app has called Claude Haiku 4.5 for months, and its developer is planning next year's maintenance budget. She wants to know whether the model is about to disappear and whether new work should still target it.

Claude Haiku 4.5 was released on October 15, 2025, and is now a legacy model. Its status reads "Active (legacy)", which matches what she sees in practice: it is still available, so her requests keep working. Its retirement date is set at not sooner than October 15, 2026.

Anthropic advises developers to consider migrating to Claude Haiku 5.5, the current Haiku model. A migration guide describes what changes when moving from Claude Haiku 4.5 to Claude Haiku 5.5, so she can use it to scope the work.